**Adding a `file` to a session in my self-hosted Claude Managed Agents environment gets refused. Surely it works if I pass the file at session creation instead?**

Changing the timing won't help, because the restriction is on the resource type. In Claude Managed Agents (beta), a self-hosted environment (`type: "self_hosted"`) accepts a single kind of session resource, `memory_store`, and rejects both `file` and `github_repository`.

The accepted type has a timing rule of its own. A `memory_store` attaches only at session creation (`POST /v1/sessions`) and cannot be added afterwards. AddResource (`POST /v1/sessions/{session_id}/resources`) handles `file` and `github_repository`, which are exactly the two types that self-hosted environments turn away. For a self-hosted session, then, the resource you can plan on is a `memory_store` given up front.